# Choosing a first task after setting up the ip-legal plugin

Once the cold-start interview of Anthropic's ip-legal plugin (claude-for-legal repository) has written your practice profile, Claude is instructed to summarize it, ask what it got wrong, and help you pick a starting point.

**If you already named a concrete first task in the interview,** the tailored capabilities list is skipped. Otherwise it is offered, because a new user may know neither what to do first nor what the plugin can do.

**If you have no preference,** the skill suggests `/portfolio`, which it describes as the fastest way to see whether the plugin's portfolio register matches your real one.

**If you mentioned a pain point,** Claude proposes a matching skill:

- When enforcement is slow, it offers the cease-and-desist skill. `/ip-legal:cease-desist` drafts a takedown or cease-and-desist with escalation routing.
- When renewals sneak up on you, it offers to pull everything due in the next 90 days. `/ip-legal:portfolio` shows trademark and patent renewal status.
- When open source is a mess, it offers a compliance check. `/ip-legal:oss-review` assesses license obligations against your house positions.

**If a knockoff has surfaced,** `/ip-legal:infringement-triage` weighs take-down against cease-and-desist against monitoring. **If a product needs a freedom-to-operate check,** use `/ip-legal:fto-triage`.

**If you want to test the plugin,** Claude offers a trial clearance on a proposed mark. `/ip-legal:clearance` runs a knock-out search with a confidence call. Connect a research tool before this first clearance. The skill says that without one every citation is flagged as unverified, and with one citations are checked against a current database. In Cowork, go to Settings → Connectors; in Claude Code, authorize when a skill prompts you.